**Administrator's note: three Claude Code settings rules that changed in version 2.1.305**

Organizations that control Claude Code through managed settings should recheck three assumptions when moving to version 2.1.305 (October 20, 2026) or later.

*The MCP allowlist.* The `allowedMcpServers` setting is an allowlist of Model Context Protocol (MCP) servers. Version 2.1.305 stopped applying that filter to one kind of server: a stdio server defined in `managed-mcp.json` that uses `${VAR}` only in its `env`. If your allowlist left such a server out, the server loads once you upgrade. Leaving it off the allowlist is no longer enough, so add it to `deniedMcpServers` to keep it off.

*Plugins mounted by Claude Desktop.* The same release changed plugins that Claude Desktop mounts by path. When the organization's managed settings set `allowManagedPermissionRulesOnly`, those plugins no longer keep their `allowed-tools`. The change was tied to that managed setting being set.

*Screen reader mode.* The release notes for version 2.1.307 (October 21, 2026) recorded a change that had been in effect since 2.1.305. The `axScreenReader` setting, and `CLAUDE_AX_SCREEN_READER` when it appears in a settings `env` block, apply from three places only: user settings, managed settings, and settings passed with `--settings`. A value in any other settings file does not apply and should be moved to one of those three.

The three changes point in different directions. The MCP change can cause a server to load that was previously filtered out, while the other two cause something that used to apply to stop applying. Check the MCP case before the rollout, because its effect arrives with the upgrade itself.